**Fixing references to old type and constant names after upgrading `anthropic`**

A project moved from 0.x to the `anthropic` Python SDK 1.x may still refer to names that have been replaced, and running `pyright` or `mypy` with 1.x installed helps find missed edits. Transport and proxy types, formerly `Transport`, `AsyncTransport` and `ProxiesTypes`, now come from the `httpx2` package that the SDK uses for HTTP. For the constant that 0.x called `READ_MAX_BYTES`, write `DEFAULT_MAX_FILE_BYTES`. For the beta block parameter type that 0.x called `BetaBase64PDFBlockParam`, write `BetaRequestDocumentBlockParam`.